**I planned to check the response after adding a credential to a Claude Tag bundle, to confirm the token I sent was stored as typed. It echoes the secret back, doesn't it?**

It never does. When you add a credential with `POST /v1/organizations/claude_tag/bundles/$BUNDLE_ID/credentials`, the Claude Tag API (beta, for organizations on a Claude Enterprise plan) leaves the secret out of its response, so there is no stored value to compare. What the response does hold is the credential's `id`. Save it, because you need it to change the credential later. Rotating the secret, for instance, sends the new value to a URL that includes that `id`.